A researcher comparing Claude models over time loses access when one of them is retired, and a user attached to a particular model is forced to migrate. Anthropic acknowledges both harms, along with a third: risks related to safety and model welfare. It hopes, at some point, to make past models publicly available again, though that is a hope and not a dated plan. In the meantime it has committed to mitigating measures, among them long-term preservation of model weights.